**Q: I'd like a whole quarter of per-user Claude cost in one request. And if I skip the end date it just runs up to today, doesn't it?**

Not necessarily, and a quarter won't fit. On the legacy Claude Enterprise endpoint `GET /v1/organizations/analytics/user_cost_report` (which needs a `read:analytics` key), a range may span at most 31 days. If you omit `ending_at`, it defaults to whichever is earlier: now, or `starting_at` plus 31 days.

`ending_at` is exclusive, so March ends at April 1:

```
GET /v1/organizations/analytics/user_cost_report?starting_at=2026-03-01T00:00:00Z&ending_at=2026-04-01T00:00:00Z
```

One timestamp rule to know: a `starting_at` or `ending_at` in the last second of a minute, such as 23:59:59, counts as the start of the next minute.